**Getting payee totals and a P&L from NetSuite**

Year-end 1099 preparation needs vendor bill payments grouped by payee, and in NetSuite those come through `ns_runCustomSuiteQL`. Whether a vendor has a W-9 on file is judged from the tax-ID field on the vendor record. A quarterly tax estimate needs the profit and loss statement instead, which `ns_runReport` provides. In both cases Claude is told to collect the fields it would collect from QuickBooks. This mapping of tools to tasks is defined in tax-season-organizer, a skill in Anthropic's Small Business plugin.